**What details does the S&P Global funding-digest skill pull for each funding round?**

The funding-digest skill, which produces a one-slide PowerPoint briefing from S&P Global Capital IQ data, extracts these items from every round and marks them as critical for the slide:

- `transaction_id`, needed for the Capital IQ deal link
- Announcement date and close date
- Amount raised
- Pre-money and post-money valuations, if disclosed
- Lead investors
- Round type (Series A, B, C, etc.)
- Security terms
- Advisors
- Pricing trend (up-round, down-round or flat)